Common Room's roi-attribution skill, part of a partner-built plugin in Anthropic's knowledge-work-plugins repository, names two example lists that merit saving as a segment after an attribution run. The first is "accounts that opened opps after the Job Change play", which serves as a lookalike seed for prospecting. The second is "accounts the team sequenced that never opened one", meaning accounts with no opportunity, and it serves as a re-engagement list. Here "opps" means opportunities, and in this skill a play is itself a Common Room segment.